The owner of a dental supply business deleted months of old email, and now his accountant wants a copy of every Claude bill from the past year. Searching the inbox turns up nothing.

Email is not the only place where the invoices live. On a Claude Team plan purchased directly on the web, an organization owner can open and download any invoice from the organization's account:

1. Find the Invoices section.
2. Click "View" next to the invoice. A new Stripe tab opens.
3. Click "Download invoice."

He repeats these steps for each invoice that the accountant needs. The new Stripe tab is an expected part of the process, and the download happens there. This route is for organization owners, so a team member without that role should ask an owner to fetch the files.